**Q: I kicked off several tasks at once at claude.ai/code and hit my limit much sooner than usual. Is that a bug?**

That's expected behavior. Each task you started is a Claude Code cloud session, which is a Claude Code session running on cloud infrastructure, and running several tasks in parallel uses up your rate limits proportionately. The more tasks you have working at the same moment, the faster the allowance goes. Those limits also aren't reserved for the cloud: they are shared with all other Claude and Claude Code usage in your account, so parallel cloud tasks leave less room for your chats and local sessions. Account for that before building a workflow around many simultaneous cloud sessions.